**Not missing a tool call after a turn was resumed**

Imagine a Claude turn made of three responses, where the first and the third each contain a client tool call. Looking only at the third would overlook one of them. In the Resumable Messages beta, the client appends the final response's `content` to the `assistant` message of the turn, and then deals with the client tools while keeping the earlier responses in view. The signal for this procedure is a response that has no `available` resumption token and a `stop_reason` of `tool_use`.